`self_hosted` is the Claude Managed Agents environment type in which your own worker supplies and runs the file and bash tools. The two web tools are an exception: `web_search` and `web_fetch` keep running on Anthropic's servers, and the self-hosted environment places no limit on the hosts they contact. Their reach is controlled on each tool's `configs` entry with `allowed_domains` or `blocked_domains`, for example:

```json
{
  "type": "web_fetch",
  "name": "web_fetch",
  "enabled": true,
  "allowed_domains": ["docs.example.com"]
}
```